**What do you call the extra results sent after the first one?**

*New to async tools on the Claude Messages API. A teammate said "late result" and "progress update" in the same breath. Are those two names for one thing?*

One is a kind of the other. A call's first result sits in the `user` message right after the call, and any `tool_result` that you send for that call afterward is a late result. What a late result does depends on its `status`:

- With `status: "running"`, it is a progress update, and the call remains open.
- Without that status, it is the call's final result, and the call ends.

So every progress update is late, but a late result such as "227 passed, 1 failed: test_login" with no `status` is final. Late results return a 400 error on models older than Claude Opus 4.8.